**`AbovePrompt` and `Pane` contexts in Claude Code**

Five Claude Code keybinding contexts depend on keyboard focus in the band above the prompt or in a pane drawn by a mod. `AbovePrompt` applies when the band, or a button in it, has focus. `AbovePromptInput` applies to a focused input field in the band or in a mod's pane, and `AbovePromptSelect` to a focused select in either place. `Pane` applies when a mod's pane has focus. `PaneField` applies when an input field or select in a mod's pane has focus.